**Q: Format for the `forceLoginOrgUUID` value in a Claude Desktop managed profile? Braces? Quotes? And we have two orgs.**

For one organization, enter the organization's ID on its own, with no braces and no quotation marks. For several organizations, enter a JSON array written as one string:

```
["ID-1","ID-2"]
```

Replace `ID-1` and `ID-2` with your Claude organization IDs. The format matters: if Claude Desktop can't read the value, it uses only the managed profile, and the Enterprise Admin Console's settings stop applying. The key, which limits standard Claude Desktop sign-in to the organizations it lists, needs Claude Desktop 2.37337.0 or later.